**The role behind "Test setup" for an EFS bucket**

"Test setup" and the checks that come after it have their own IAM role in a customer-held Amazon S3 bucket used with Claude Platform's Enterprise Frontier Safeguards (EFS). The Terraform setup file lets that role write, read and delete objects, versions included, within two prefixes: `verify/` and `safeguards-data/verify/`. The statement `ListVerifyVersions` adds version listing for the same prefixes, and `ReadBucketConfiguration` covers reads of the bucket's settings. This is the verify role, whose policy is named `anthropic-verify`.

```hcl
{
  Sid       = "ListVerifyVersions"
  Effect    = "Allow"
  Action    = "s3:ListBucketVersions"
  Resource  = local.bucket_arn
  Condition = { StringLike = { "s3:prefix" = ["verify/*", "safeguards-data/verify/*"] } }
},
```